Finding one invoice among a year's worth, or seeing at a glance where income is heading, is easier in a spreadsheet that has column filters, frozen headers, trend charts and clear formatting. A freelancer does not have to set these up by hand. When invoice records are uploaded to Claude and it organizes them into a spreadsheet, it includes such features as part of the file. To see and use them, download the file and open it, because the chat preview leaves them out.